**Q: I'm new to the litigation-legal plugin. When I bring in a new matter with `/matter-intake`, is there one central list it gets added to, and where is it?**

There is. The `/matter-intake` skill, part of the litigation-legal plugin in Anthropic's claude-for-legal GitHub repository, appends one structured YAML row for each new matter to a shared log file:

```
~/.claude/plugins/config/claude-for-legal/litigation-legal/matters/_log.yaml
```

Each row follows the log's schema, so every matter is recorded in the same shape. That uniformity keeps the portfolio comparable and lets the plugin's status skill roll matters up. The row is separate from the two per-matter files that intake also creates: `matter.md`, which holds the narrative intake, and `history.md`, which becomes the event record.